**Is there a prescribed sequence for driving down a Claude app's cost with an eval, or do I try levers in whatever order occurs to me?**

There is a set order. It applies when lower cost is the objective of the `/claude-api hillclimb` run, not merely a ceiling on what the loop itself may spend:

1. Caching health
2. Prompt audit
3. A model × effort staircase walk
4. A prompt climb on the frozen model
5. A down-left re-probe
6. A registered joint confirm

Caching and the prompt audit come before the model and effort walk, and the prompt climb waits until the model is frozen. The cost variant of the loop also brings pre-registered adoption gates and cost-specific stopping rules, while the headline metric is held within noise of baseline.